**"File frame" keeps coming up in our planning meetings and I've been nodding along. What is it?**

It's the request Anthropic sends to your AI security server during a file check, the beta feature that screens covered claude.ai uploads for Claude Enterprise organizations. A file frame describes three things:

- **The file:** its metadata and sensitivity labels.
- **The member:** ID, email address and group names, each when available.
- **The context:** the app that was used, plus the conversation ID if that app sends one.

The file's content is added only when **Send file content** is on. Write your handler so that it tolerates a missing email address, group list or conversation ID, because none of those is guaranteed.